**How to trace a value in an estate and tax brief back to its system**

The estate-and-tax-brief skill in Anthropic's Claude for Financial Advisors plugin tells Claude to preserve where each answer came from, so that an advisor or reviewer can check it.

**For titling or beneficiaries,** look at the Actual titling / beneficiary cell of the comparison table. It names the system that returned the value. When that system reports owners and roles, as a custodian does, each owner appears beside the registration with a role such as owner, joint tenant or trustee. A cell filled by one system will not also show another system as pending.

**For tax figures,** go to the Prior-year tax look-back, where each figure is attributed to its return or report and rates are shown with their tax dollars and income basis. The neighboring sections, Since We Last Met (what was discussed and actioned) and Document status (key documents, whether each is signed/executed, and document-internal observations), name their system on the first line.

**Find the citation** beside its value or in a numbered note under the table. It keeps the system name, citation id and page; only the document's name may be shortened.

**Find the link** whole, next to the system's name: in the Actual cell, on the first line of the section that a data read fills, or in a "Nothing found" sentence or pending marker. There is no separate list of links.

**Ask to see the source** if needed. Claude then lists this directory:

```
${CLAUDE_PLUGIN_ROOT}/providers/
```

If it contains a folder named for the system, Claude reads all of its files and follows what they say about showing a cited source. Otherwise, or if they say nothing on that point, Claude says it can't open the source from there and repeats the brief's citation and link.